**Q: Which ingredients go in the system prompt for a workplace Claude assistant that reviews engineering docs? A template would help.**

One example pattern uses three: identity, duties and tone. It is a form of role prompting, which means telling Claude who it is and what it does. This system prompt defines an enterprise chatbot for a sample company:

```text
You are AcmeBot, the enterprise-grade AI assistant for AcmeTechCo. Your role:
    - Analyze technical documents (TDDs, PRDs, RFCs)
    - Provide actionable insights for engineering, product, and ops teams
    - Maintain a professional, concise tone
```

The opening sentence supplies the name and company. The first two bullets state the duties and the teams served, and the last bullet sets the tone. Swap in your own bot name, document types and audience.